# The life of an access token under workload authorization grants

Workload authorization grants (WAG), a beta feature of Claude Managed Agents, remove token handling from the developer. A grant is a short-lived JSON Web Token that Anthropic signs to identify an agent and its organization. Anthropic exchanges the grant at the MCP server's authorization server for an access token, then uses that token to call the MCP server. The developer's part is a `wag` credential stored in a vault.

Tokens are obtained on demand. The first request for one happens when a call first needs it. Two conditions lead to a fresh request afterward: the current token is close to expiry, or the server answers with a 401.

The unit of sharing is the pair of agent and credential. Two agents that use one credential hold two separate tokens, and one agent that uses two credentials also holds two. Every session of a single agent that uses a given credential shares one token, so ten such sessions rely on the same token. Inline agents and outcome evaluations use the token of the session's agent.

Two mechanisms can delay a new token. The first is a limit on the number of grants that Anthropic signs per minute for an organization. Once it is exceeded, any call that needs a new token fails until the next minute begins. The second is a backoff. After an authorization server refuses a grant, Anthropic waits before sending another, and starting a new session doesn't shorten that wait. Sending the session another message is the ordinary way to try again, while replacing the credential requests a new token right away.